Yuki administers laptops for a game studio whose Google key file names an in-house token server, and the updated app now rejects it. The studio already has a small program that fetches a valid bearer token, and Yuki would rather not touch device-wide settings files.

A credential helper fits. Claude Desktop 18.57950.2 and later, on 3P with Google Cloud's Agent Platform (formerly Vertex AI), refuse a credentials file whose `token_url` or `service_account_impersonation_url` is outside Google's own services. Instead of listing the host in `CLAUDE_CODE_GOOGLE_CREDENTIAL_HOSTS`, Yuki can set `inferenceCredentialHelper` in place of the file. The helper is an executable on each device that prints a token, which the app sends as the bearer token on each inference request.

One more key may need attention: where `inferenceCredentialKind` is set, Yuki must change it to `helper-script`.